The `command` field of the Claude Code `statusLine` setting runs in a shell. It can therefore hold an inline command, with no separate script file. This example uses `jq`, a command-line JSON parser, to read the JSON session data Claude Code sends and display the model name and context percentage in the status line:

```json
{
  "statusLine": {
    "type": "command",
    "command": "jq -r '\"[\\(.model.display_name)] \\(.context_window.used_percentage // 0)% context\"'"
  }
}
```